# Worked example: testing a new Google Drive connector in Claude Tag

Priya administers Claude Tag for a product team. Members want Claude to answer planning questions from the team's own files, and grounding answers in a team's documents is what the Google Drive, Calendar, and Gmail connectors add to Claude Tag. She starts with Drive.

**Setup.** Priya uses a dedicated Google account, `claude@yourcompany.example.com`, instead of her own, because the connector is shared: anyone in a channel where it is on can ask Claude to read whatever that account sees. She shares the planning folder with the account in Google. Then she opens **Organization settings > Claude Tag > Claude's connectors**, clicks **Add**, selects **Google Drive**, clicks **Sign in with Google Drive**, and approves the Google consent screen.

**First test: access.** She goes to a channel where the connector is on, opens a new thread, and types:

```text
@Claude what can you access from this channel?
```

Google Drive is among the items Claude lists.

**Second test: an actual read.** To confirm that the connector works, Priya remains in that thread and asks Claude to read something from the service. A named document is the natural choice for Drive, so she picks one from the folder she shared:

```text
@Claude read the document "Q3 roadmap" from Google Drive
```

Claude returns with the document's content, which confirms the connector is working.

**Repeating the pattern.** When Priya later adds **Google Calendar**, she follows the same two steps: the access question in a new thread, then a read request in that same thread. For Calendar, she shares the team calendar with the dedicated account beforehand and asks Claude for today's events.